`artifactsClaudeEnabled` ("Allow Claude in artifacts") is a boolean managed-configuration key in Claude Desktop on 3P (third-party mode), available since version 19.9903.0, that lets artifacts ask Claude. When it is off, an artifact still opens, and its requests to Claude fail. On a device, it covers every live artifact (interactive page) and every other artifact whose page asks Claude itself. Stopping live artifacts altogether is the job of `liveArtifactsEnabled`.